**The audit wrapper: one path for all bash commands**

An audit wrapper is a single function through which an application routes every command requested via the Claude API bash tool (`bash_20250124`). It writes two records for each command. The command itself is logged before execution begins, and the output is logged after execution completes. Because the first record exists before anything can go wrong, a command that hangs or breaks the bash session still appears in the audit trail.